**Setting `approve_each_round`**

With `approve_each_round` set, the `/claude-api hillclimb` loop, which repeatedly changes a Claude-powered app and re-runs a fixed eval, gains a checkpoint in every round. The loop presents the proposed diff together with a one-line rationale and then waits, and the eval does not run until the user says yes. A refusal is treated as a reverted round, and the reason the user gave goes into that round's `change.md` file.